Predicting before measuring makes every round of a Claude cost search a correction of the optimizer's own forecasts. One measured search shows the sequence. Both of its round-2 cells (the configurations tested) landed just below the intervals the optimizer had worked out. The optimizer said so and re-centered its predictions. For round 3 it registered a falsifier, a named outcome that would mark a lever as dead, and that falsifier is what cleanly caught that the prompt lever produced no win.